Sixteen tools give an AI access to Trepp's data, knowledge and analytics. Two have names beginning with `search_`: `search_bonds` and `search_properties_loans`. The other fourteen begin with `get_`: `get_articles`, `get_bond_pricing`, `get_bonds`, `get_comparables`, `get_deal`, `get_entity`, `get_financials`, `get_leases`, `get_loans`, `get_market_data`, `get_portfolio`, `get_proforma`, `get_property` and `get_usage_summary`. Together they make up the tool list of TreppMCP, Trepp's connector on the Claude marketplace.